Run certificate renewal for an MCP tunnel on Claude Platform (research preview) twice in a row with default settings, and a new server certificate is issued both times, however much validity was left. To make `setup renew-cert` leave a certificate alone while it has more than a chosen amount of time remaining, pass that amount as a duration. The flag is `--renew-before`, and its default of `0` explains the unconditional behavior.

```bash
docker compose run --rm setup renew-cert --output dir:/path --renew-before=720h
```